**Q: When a teammate tests prompts in the Claude Console playground, which API key does that usage get charged to? I assumed it borrowed one of ours.**

It isn't associated with any API key. In the legacy Usage and Cost API for Claude Console organizations, playground usage is reported with `api_key_id` set to `null`, and the same is true of usage from the legacy Anthropic Workbench that came before the playground. Grouping by that dimension doesn't fill in a value:

```bash
curl "https://api.anthropic.com/v1/organizations/usage_report/messages?\
starting_at=2025-01-08T00:00:00Z&\
ending_at=2025-01-15T00:00:00Z&\
group_by[]=api_key_id&\
bucket_width=1d" \
  -H "anthropic-version: 2026-10-21" \
  -H "x-api-key: $ANTHROPIC_ADMIN_KEY"
```

Make sure any per-key report accepts a `null` key, or the playground tokens will drop out of its totals.